# Choosing an install behavior for a Claude for Government plugin

Every plugin on the **Plugins** card (**Settings > Config** in the Claude for Government admin portal) has an install behavior, which decides how it reaches members' Claude Desktop. There are two choices.

**Should everyone get the plugin with no effort?** Pick **Auto-install**. The plugin is installed on each member's Claude Desktop, and the member takes no action. This choice does not make the plugin permanent: a member is able to remove it, and on the device where they did so it remains removed.

**Should members decide for themselves?** Pick **Members choose**. The plugin is offered, and members install it from their organization's plugins in Claude Desktop.

**Is the plugin coming from a marketplace archive?** A marketplace archive is one upload holding several plugins, and whatever you add from it begins as **Members choose**. If one of those plugins should reach everyone, change it afterward.

**Does an existing plugin need a different behavior?** Set the new behavior on the plugin's row, then save the change.

**Should members bring plugins of their own?** Install behavior does not govern that. Two other settings do: **Let members add plugin marketplaces** and **Let members add their own plugins**. Both are off by default. Plugins that members add are kept apart from the ones administrators deliver, and the **Plugins** card does not list them.